An online auction house worries about two bids landing in the same millisecond. Its developer wants several unconnected opinions on each patch to the bidding code and has begun a loop that registers one new reviewing agent per opinion.

The loop is unnecessary in Claude Managed Agents (beta). A coordinator, the agent that delegates within a multiagent session, can spawn one rostered agent many times. Every spawn is a thread, a context-isolated event stream with its own conversation history, so the same review brief sent to several read-only threads produces independent passes. Define the reviewer once with the Python SDK and add `reviewer.id` to the lead's roster:

```python
reviewer = client.beta.agents.create(
    name="Concurrency reviewer",
    description="Read-only reviewer for race conditions. Spawn several on the same change for independent reviews.",
    model="claude-sonnet-5-6",
    system="Review only the files you are pointed at. Report each finding as file:line.",
    tools=[{"type": "agent_toolset_20260401",
            "default_config": {"enabled": False, "permission_policy": {"type": "auto"}},
            "configs": [{"name": n, "enabled": True} for n in ("read", "glob", "grep")]}],
)
```